A public library's catalog assistant will expose two MCP servers to Claude, and its developer is drafting a certificate that names only the bare tunnel hostname. She is manually provisioning the Helm chart for MCP tunnels on Claude Platform (research preview), which means generating the server certificate herself.

That draft misses a requirement. The certificate's SAN (subject alternative name) must include `*.<tunnel-domain>`. Claude reaches each configured route at a subdomain such as `docs.<your-tunnel-domain>`. With her domain exported as `TUNNEL_DOMAIN`, the SAN line in the OpenSSL extension file reads:

```
subjectAltName = DNS:${TUNNEL_DOMAIN},DNS:*.${TUNNEL_DOMAIN}
```

It also helps to know where the certificate is used. The tunnel's proxy listens on plain WebSocket. The TLS layer, called inner TLS, travels inside that WebSocket stream and uses this server certificate.